# Planning a Rollback from Claude Opus 5.6 to Claude Opus 5.5

A staged upgrade usually keeps a way back to the older model. Several differences between the models shape that plan.

**Reasoning doesn't follow the conversation back.** Thinking blocks from Claude Opus 5.5 carry over to several other models. Those from Claude Opus 5.6 don't, and the API drops them from a request addressed to another model. Don't strip them from stored history. Sending the full history lets Claude Opus 5.6 read its blocks if the conversation later returns to it.

**The account matters on return.** Claude Opus 5.5's blocks aren't tied to an account. Claude Opus 5.6's blocks work only in the account that produced them or a linked one, and the API drops them elsewhere. On the Claude API, accounts are organizations. If you operate several, continue each conversation in the one where it started.

**Effort needs a tested value per model.** Both models offer the same five effort levels with `medium` as the default, yet the same level doesn't mean equal thinking. Test several levels on your own tasks, beginning with `medium`, and record the choice for each model separately.

**Toggling prompts or tools can break the return trip.** The API checks that the system prompt, tools and messages before a thinking block haven't changed. On Claude Opus 5.6, a Messages API request that fails gets a "bound to a different conversation" 400 error by default. A changed tool list on an MCP server can be enough. Migration fixes that alter the system prompt or tools therefore belong in new conversations only.